Task budgets on Claude Platform give the model a budget that it can see, and the model paces itself to that budget. The feature works on supported models only and uses a beta header. Anthropic's task budgets documentation explains what a task budget counts, which models support it and what happens when the budget runs out.